**Errors on rounding, statistics and logarithms**

While computing a standard deviation, the agent received errors for `sum()`, `std()`, `round()`, `int()` and `math` library functions. On a pH problem it tried three logarithm spellings, `log10`, `ln` and `log`, and none was defined. These failures all had one cause: the functions were not supported by the example `calculator` tool being tested. They are recorded in the sample report of the Claude Cookbook's "Tool evaluation" notebook, a Python example published September 10, 2025, whose code sets the model to `claude-sonnet-4-6`.